Two lookups fail in a telecom installer's rollback tool, one with `400` and one with `404`, and the tool prints "not found" for both. The Claude Enterprise Plugins API uses the two codes for different mistakes in the `{version}` part of paths such as `GET /v1/organizations/plugins/{plugin_id}/versions/{version}`.

A `400` means the value does not start with `pluginver_`. A manifest version such as `1.5.0`, or a `plugin_` ID pasted into the wrong field, fails this way. A `404` means the prefix is right but the ID is not a version of that plugin, for instance when it was copied from a different plugin's history.

The literal `latest` avoids the `400` only on endpoints that state they accept it. Getting a version accepts `latest`, whereas downloading files from `/versions/{version}/content` needs a real version ID.